**Our team names secrets like `llm-gateway-key`. Is that OK for the gateway key variable in the Managed Agents chart?**

That name won't fit. On Kubernetes, the variable name for a self-hosted Claude Managed Agents gateway key takes capital letters, digits, and underscores, so lowercase letters and hyphens are out. `LLM_GATEWAY_KEY` is the equivalent that follows the rule.

A second restriction applies even to well-formed names. The server chart refuses a name that the chart or the server already uses for something else, and `HTTPS_PROXY` is one example. Whatever you choose, use the same name in two places: the `var` under `inference.credentials.env`, and the entry in the `cma-server-upstream` Secret (named differently with `earlierNames: true`).